RingCentral Chat, the Beta plugin that connects Claude to RingCentral Team Chat, includes a feature its listing calls "Smart Team Discovery & Management." With it, a user can search for relevant teams, join or leave teams, and manage team members from Claude. The listing attaches a condition to these abilities: they are subject to user permissions.